The `ant` CLI requests summarized adaptive thinking through a YAML heredoc whose `thinking:` key holds `type: adaptive` and `display: summarized`.

```bash
ant messages create <<'YAML'
model: claude-opus-5-6
max_tokens: 16000
thinking:
  type: adaptive
  display: summarized
messages:
  - role: user
    content: Plan a no-downtime move of a 2 TB orders table.
YAML
```

On Claude Opus 5.6, `display: summarized` makes each `thinking` block carry a summary instead of an empty field. The Python SDK expresses the same setting by passing `thinking={"type": "adaptive", "display": "summarized"}` to `client.messages.create`.